Three colleagues each want a policy fix drafted. One has a tracking number, one can only explain the problem, and one has a comparison summary copied from an earlier step.

All three can use the policy-redraft skill in the `regulatory-legal` plugin (Anthropic's anthropics/claude-for-legal repository), which accepts the gap in any one of three forms.

The first colleague gives a `GAP-ID`, and Claude loads its entry from the gap tracker or the matter-level equivalent:

```
~/.claude/plugins/config/claude-for-legal/regulatory-legal/gap-tracker.yaml
```

The second describes the gap in a message, and Claude captures the requirement, the regulation and the affected policy. The third pastes a diff summary from `/regulatory-legal:policy-diff` output. In each case the current policy text and the rule text are still required.